**Q: Claude Enterprise seat migration day: what actually changes?**

On the migration date, Anthropic converts every Standard and Premium seat in your Claude Enterprise org to a Claude Enterprise seat. Three things change or may need attention:

- **Seat labels:** Standard and Premium become Claude Enterprise.
- **Billing:** line items use the new Claude Enterprise seat name.
- **SCIM:** if you provision users from your identity provider with SCIM, the group mapping labels may need updating.

For that last item, organizations with group mappings enabled should confirm after the flip that group assignments reference the new seat type.